**Which endpoint serves Skills on the Claude API? Also, our older code has `skills-2025-10-02` in it, and I'm not sure whether we should move off it.**

The Skills API is served at `/v1/skills`. As for the identifier in your code, Anthropic documents migration steps from `skills-2025-10-02`, so there is a defined path off it. You'll find those steps in the Skills Guide on platform.claude.com, which also covers usage of `/v1/skills`. A practical approach is to search your codebase for `skills-2025-10-02`, note each place where it appears, and apply the guide's steps there. For the folder structure and `SKILL.md` format of a Skill itself, see the separate Agent Skills overview.